**Keeping the Claude Code JetBrains plugin current and quiet**

Plugin updates for Claude Code in a JetBrains IDE can be found and installed without manual checks, although they take effect only on restart; the option for this is **Enable automatic updates**. A user who doesn't want alerts about a missing Claude command can skip them with **Suppress notification for when Claude Command is not found**. Look for the pair among the general settings at **Settings → Tools → Claude Code [Beta]**.